**Q: I've been using `client.skills().list(...)` in the Rust SDK and thought it would cover skill activity across my org too. It just returns `Skill` objects. Where's the activity data, and is there something similar for artifacts?**

`client.skills().list(...)` calls `GET /v1/skills` and returns `Page<Skill>`. The activity data is under the beta analytics namespace of the Anthropic Rust SDK.

Skill activity comes from `client.beta().organization().analytics().skills().list(SkillListParams)`. It calls `GET /v1/organizations/analytics/skills`, and awaiting it returns `Page<BetaAnalyticsSkillActivity>`. Its parameter type has the same name, `SkillListParams`, as the one for `client.skills().list(...)`, so go by the method chain to tell them apart.

Artifacts have a matching method: `client.beta().organization().analytics().artifacts().list(ArtifactListParams)` calls `GET /v1/organizations/analytics/artifacts` and returns `Page<BetaAnalyticsArtifactActivity>`.